**Q: If I pick the wrong answer in the Verification Portal while signing up for Enterprise Frontier Safeguards, can I just flip it back?**

Not always, so answer carefully. During sign-up for Enterprise Frontier Safeguards (in beta), your answer about use can take effect immediately. Switching to **Customer use**, meaning people outside your business use your product, ends access that's only for internal use and can block some requests.

Two things can't be reversed by you. You can't go from **Customer use** back to **Internal use** (only your team uses Claude), and you can't remove a record that an organization doesn't process protected health information (PHI). For either one, contact Anthropic support.